**30-day retention: a workspace setting with no model filter**

Workspace 30-day retention, available to organizations with legacy zero data retention (Legacy ZDR), draws its boundary around the workspace. Its purpose is access to Covered Models (Claude models that require 30-day retention, such as Claude Opus 5.6), yet it covers the workspace's Claude API requests to every model. Other workspaces in the organization keep Legacy ZDR. In the default workspace the reach can be wider, because requests from people who didn't choose a workspace can be covered as well.